**Q: I'm new to people ops and don't have a salary spreadsheet yet. I assume /comp-analysis in Anthropic's HR plugin is useless until I have one to upload?**

No, a dataset is only one of three inputs that the skill accepts. Option A is a single-role analysis, a question about pay for one role in one place, such as "What should we pay a Senior Software Engineer in SF?" Option B is uploaded comp data, either a CSV or pasted comp bands. Option C is equity modeling, for example "Model a refresh grant of 10K shares over 4 years at a $50 stock price." Without a spreadsheet you can still use Options A and C. The skill belongs to the HR plugin in anthropics/knowledge-work-plugins.